Tomás inherited a TypeScript chatbot whose dependencies have not been touched since spring 2026. His manager wants a newer Claude model, and he needs to know how far to upgrade the client library.

The Anthropic TypeScript SDK added each model in a specific release:

| Model | SDK version | Date |
|---|---|---|
| `claude-opus-4-7` | 0.90.0 | 2026-04-16 |
| `claude-opus-4-8` | 0.100.0 | 2026-05-28 |
| `claude-mythos-5`, `claude-fable-5` | 0.103.0 | 2026-06-09 |
| `claude-sonnet-5` | 0.108.0 | 2026-06-30 |
| `claude-opus-5` | 0.115.0 | 2026-07-24 |

For `claude-opus-5`, the matching SDK release is 0.115.0; for `claude-sonnet-5`, it is 0.108.0. He should also check which model the chatbot uses today, because version 0.89.0, released on 2026-04-14, marked Sonnet and Opus 4 as deprecated.